**Q: How do I install Code Modernization? Anything to know before running it on our big system?**

You need Claude Code first. Then install the plugin from Anthropic's official marketplace with this command:

```
/plugin install code-modernization@claude-plugins-official
```

Before you start, plan for the usage. Some steps of the Code Modernization plugin start many agents at once, so its README tells you to expect real usage on a large system. The README's advice is to begin with a pilot of one module or one unit, and not to point the plugin at the whole estate on the first run.